To tell whether a role assumption in your AWS logs is Anthropic's, compare the calling account with the one in your setup file. This applies to the IAM roles created when you set up an Amazon S3 bucket for Enterprise Frontier Safeguards (EFS), in beta on Claude Platform: all `AssumeRole` calls that CloudTrail records for them should originate from that Anthropic account. If your file came from the Claude Console, the account is `804820989669`.